Messaging between parallel sessions in Claude Code lets Claude in one session send a message to another session, for example when a change it is making affects that session's work. A parallel session is a full Claude Code instance with its own task, Git worktree and conversation. The message has a firm limit: it carries only the text that Claude writes. The conversation history and the files do not travel with it.